After every weekly meeting, a legal operations manager spends half an hour opening new requests, moving tasks along and leaving notes for colleagues. She would rather tell Claude what was decided and have the records changed for her.

The Sandstone connector for Claude can do this, on one condition. Sandstone is a system that holds a legal department's requests and related work, and through its connector Claude can create and update requests, tasks and comments on the user's behalf. It does so only if the user allows it when connecting. The manager therefore makes the choice at the moment she connects Sandstone to Claude. Once she has allowed it, she can ask Claude in the conversation to create a request, update a task or add a comment. Without that permission, Claude does not create or update those records.